The `id` inside the `group` object is the stable key for a rate limit group in the Rate Limits API, part of the Claude Admin API. It has the same value in every organization and on every workspace override, and it never changes. Use it to match entries across organizations or against your own catalog. The entry's own `id` differs for each organization, and `models` changes when Anthropic moves a model between groups, so neither serves as a key.